**First message and default blocks of a subagent run in Claude Code's stream**

A forked skill (a skill that runs in a subagent) opens its part of the `claude -p --output-format stream-json` output with a `user` message, and so does a foreground subagent other than a fork. That opening message contains the skill's content or the subagent's prompt. By default, what follows from the run is its `tool_use` and `tool_result` blocks. For a forked skill Claude starts with the Skill tool from the main conversation, those blocks need Claude Code v2.1.86 or later and the first `user` message needs v2.1.265 or later.